An application may want Claude to work at a different effort level for a later part of a conversation while still reading from the prompt cache. Altering effort at the top level of the Claude API request puts the cache at risk, since a changed request setting can restart it. The form suited to an append-only history is per-message effort.